# Project tags on classic projects and the new version of projects

Claude Enterprise reports spend through project tags, where a tag such as `cost_code` holds one value such as `CC-1042` per project. Classic projects and the new version of projects, which is in beta, both support tags, but they differ in who sets them, how they are identified and how they are named in reports.

On the new version, only the project's creator or an Admin API key can apply tags. Projects protected with trusted devices can't be tagged yet. Upgrading a project carries its tags across, with one exception: projects upgraded on or before November 30, 2026 may need their tags added again.

The Admin API, itself in beta, sets tags with a key that has the `read:project_tags` and `write:project_tags` scopes:

```
POST /v1/organizations/apps/projects/claude_proj_.../tags
anthropic-version: 2026-10-21
anthropic-beta: ce-project-tags-2026-10-09

{"tags": {"cost_code": "CC-1042"}}
```

For a project on the new version, the identifier is the `chan_` ID shown in its URL. For a classic project, the URL's ID is the wrong one, and the `claude_proj_` ID is needed. IDs can be listed with `GET /v1/organizations/analytics/apps/chat/projects?date=YYYY-MM-DD`. That call takes a date at least one day old, returns only projects that had chat activity on it, and requires the Analytics API to be on and the key to have `read:analytics`.

Naming differs in reports too. The Spend by tag section of Organization settings > Spend > Usage, and its CSV export, display private projects as "Private project." A new-version project is displayed that way unless everyone in the organization can open it. Classic private projects still show their real names in the Analytics dashboard, the Analytics API and the Compliance API.